When a developer wants to know how a Claude SDK changes a JSON schema for structured outputs, or which language-specific options exist in the Java, PHP, or Ruby SDK, both questions fall under one topic on Claude Platform. Structured outputs, the Claude API feature in question, holds Claude's reply to a JSON schema supplied with the request. The transforming of those schemas by the SDKs, along with the options offered for Java, for PHP, and for Ruby, goes by the name structured outputs SDK helpers.